**Why a saved fast mode preference is ignored on Google Cloud**

Claude Code users on Google Cloud can't make fast mode (quicker responses at a higher token price) a saved default. Both providers, Agent Platform and Claude Models on Google Cloud (Anthropic managed), need it requested each time: with the `/fast` command in every interactive session, or with the `--settings` flag in non-interactive mode, as in this Agent Platform example:

```bash
claude -p "Summarize this project" --model claude-fable-5-2 --settings '{"fastMode": true}'
```

The entry that Claude Code disregards in managed, local, project and user settings on these providers is `"fastMode": true`.